Priyanka maintains a tutoring app built in React Native, where students join video lessons inside the app. The meeting feature worked a few months ago, and she wants to know whether she can assume it will keep working the same way after she updates her dependencies.

The Zoom plugin, a partner-built Claude plugin in Anthropic's knowledge-work-plugins GitHub repository, addresses this with version drift guidance for the Zoom Meeting SDK React Native wrapper. The guidance exists because the wrapper and the native SDKs evolve between versions, so what held for one version needs checking again on the next.

Priyanka can find it at `partner-built/zoom-plugin/skills/meeting-sdk/react-native/troubleshooting/version-drift.md`. It lists things to reconfirm, such as option names and Expo support status, followed by a five-step upgrade checklist that ends with re-validating Android and iOS setup requirements.